**Quick one: which thinking-related tweaks are cache-safe on the Claude API?**

These changes between requests keep the prompt cache for tools, system prompt and messages:

- Setting a thinking or effort value to its default.
- Changing the thinking `display` setting.
- Appending per-message effort.
- Adding guidance to the latest user message.

Making no change at all keeps the cache too. The risky edits are different ones. Changing `thinking.type` or `budget_tokens` misses the cache on messages and, depending on the model, can miss on tools and system prompt. Changing top-level effort can also cause misses. When one step of a cached conversation needs different handling, per-message effort or guidance in the latest user message leaves the cache intact.